**No plan in the response text, none in any Write call I captured. Last resort for Claude Agent SDK plan mode?**

Check `~/.claude/plans/`, Claude's internal plan directory, where an agent running with `permission_mode="plan"` may have saved its plan. The Claude Cookbook chief of staff notebook (Python) uses that directory as a safety net when other methods fail. It reads the most recent `.md` plan file, but only if the file is from the last 5 minutes:

```python
file_age = datetime.now().timestamp() - os.path.getmtime(most_recent)
if file_age > max_age_seconds:  # default: 300
    return None, None
```

In this helper, `most_recent` is the path of the newest plan file. An older file is ignored, and the helper also returns nothing when the directory is missing or holds no plan files.